**How do I run a check after everything Claude Code does, without listing each tool? Failed calls too, ideally.**

Register a `PostToolUse` hook and either leave out `matcher` or set it to `"*"`. The hook then runs after any tool completes successfully. Since it no longer filters by tool name, have the hook work out what changed, for instance by running:

```bash
git status --porcelain
```

That setup covers successful calls. For tool calls that fail, Claude Code has a separate event named `PostToolUseFailure`, so add the same hook under that event too. With the hook listed under both events, your check follows successful and failed calls alike.